**When I roll users up by team, a row no longer represents one person. What does the last activity date mean then?**

On grouped rows it describes the group as a whole. The Claude API's List User Activity endpoint (`GET /v1/organizations/analytics/users`, Claude Enterprise plan, `read:analytics` scope) aggregates members per RBAC group when you send `group_by[]=rbac_group_id`. For those rows, `last_activity_date` is the latest day on which any member of the group was active. In single-day mode it is simply the `date` you requested.

One active member is enough to give the group a recent date, so the value does not show that everyone in the group used Claude. To check individuals, request ungrouped rows, which are per member. The field is omitted while last-activity reporting is not enabled for the organization.